A school district's IT administrator keeps the Office Store disabled. She has already downloaded the Claude for Word custom manifest, the XML file at https://pivot.claude.ai/manifest-word.xml, and wants to try the add-in on her own account before any teacher sees it.

The custom manifest deployment for Claude for Word allows that. She signs in to the Microsoft 365 Admin Center at https://admin.microsoft.com and opens Settings, Integrated apps. There she selects "Upload custom apps", chooses "Office Add-in", then "I have a manifest file on this device", and uploads the file. At the assignment step, the options are the entire organization, specific users, specific groups, or just herself for admin testing, and she picks herself. She reviews the settings and selects "Deploy".